**Prompt-byte config fields in commerce-agents**

Fields marked `(prompt)` in `commerce_common/config.py` and in the shopping and merchant role configs are the settings that Anthropic's commerce-agents reference agents render into the static system text or the tool list. The commerce-prompt-caching skill in the commerce-builder plugin adds two more, `enable_analysis` and `max_items_per_change`, because the merchant tool builder reads them. Since these values become part of the cached request prefix, the skill treats a change to any of them as a redeploy, and the next request misses the prompt cache.